**Q: I wrote a generic helper in Go that accepts `*pagination.PageCursor[T]`, assuming all org analytics lists return that. It works for connectors but not for cost. Why?**

The assumption holds for only part of the beta `client.Beta.Organization.Analytics` group in the Anthropic Go SDK, because its `List` methods return two different page types.

- `*pagination.PageCursor[...]` comes back from `Summaries`, `Users`, `Apps.Chat.Projects`, `Projects`, `Connectors`, `Plugins`, `Skills` and `Artifacts`.
- `*pagination.ReportPageCursor[...]` comes back from `Usage`, `Cost`, `UsageReport`, `UserUsageReport` and `CostReport`.

Your helper matches `Connectors.List`, which returns `*pagination.PageCursor[anthropic.BetaAnalyticsConnectorActivity]`. `Cost.List` returns `*pagination.ReportPageCursor[anthropic.BetaAnalyticsCostItem]`, so the usage and cost resources need code written for the `ReportPageCursor` type.